**Getting and setting knowledge in Lovable at two levels**

Knowledge in Lovable's Claude connector is handled at project level and at workspace level, with matching tool names for each. On the project side, the pair is `get_project_knowledge` and `set_project_knowledge`. The workspace side follows the same naming pattern with `get_workspace_knowledge` and `set_workspace_knowledge`. All four are tools of the Lovable MCP Server, which the Claude marketplace lists as Lovable, with the tagline "Build, iterate, inspect, and deploy Lovable apps".